`AnthropicAws` (TypeScript) and `Anthropic\Aws\Client` (PHP) are beta SDK clients for Claude Platform on AWS that accept identically named camelCase options. `apiKey` takes an API key, `awsAccessKey` and `awsSecretAccessKey` take AWS keys for Signature Version 4 (SigV4) signing, `awsProfile` names an AWS profile, and `awsRegion` sets the region. Their installs differ:

```bash
# TypeScript
npm install @anthropic-ai/aws-sdk

# PHP
composer require anthropic-ai/sdk aws/aws-sdk-php
```